**Can one response contain results, text, code and tool calls together?**

*I'm writing a handler and expected each message to be either text or a tool request. What can a response hold when Claude is calling tools from its own code?*

Expect a mix. With Programmatic Tool Calling (PTC), where Claude writes code that calls tools from the code execution environment, a single Claude API response can combine several block types. In the Claude Cookbook's Python example (November 24, 2025), claude-sonnet-4-6 returned one six-block message with stop reason `tool_use`:

1. A Code Execution Result with the stdout of the previous script.
2. A text block introducing the next step.
3. A Server Tool Use block holding new code.
4. Three Tool Use blocks (blocks 4 to 6), each a `get_custom_budget` call made by that code.